# How Claude Code Action Is Organized

Claude Code Action is the GitHub Action kept in the repository `anthropics/claude-code-action`. It offers two ways to put Claude to work. Tag mode lets Claude respond to `@claude` mentions on issues and pull requests, and agent mode runs a task supplied through the `prompt` input. The action detects the mode on its own with `detectMode()` in `src/modes/detector.ts`: a provided `prompt` means agent mode, and a comment or issue event containing `@claude` means tag mode.

Both modes run through one entrypoint, `src/entrypoints/run.ts`, which orchestrates four stages. Prepare covers auth, permissions, the trigger check, and branch and comment creation. Next the Claude Code CLI is installed. Claude is then executed, and cleanup finally updates the tracking comment and writes the step summary.

Execution relies on functions in the `base-action/` directory, which `run.ts` imports directly instead of launching as a subprocess. That directory also ships on its own as `@anthropic-ai/claude-code-base-action`, and the repository's CLAUDE.md tells contributors not to break its public API. Its configuration does not come straight from action inputs. `action.yml` sets environment variables prefixed with `INPUT_`, and `base-action/` reads those.

A few conventions apply across this code. The project sets `moduleResolution: "bundler"`, so an import needs no `.js` extension. Calls to the GitHub API should use the retry logic in `src/utils/retry.ts`. MCP servers are installed automatically at runtime, in directories that follow this pattern:

```
~/.claude/mcp/github-{type}-server/
```